The `resources` parameter at session create attaches memory stores to a Claude Managed Agents session, and it works identically for self-hosted and cloud environments. Each store is an entry of type `memory_store` with a `memory_store_id` and an `access` value, and a session can have up to 8 of them. In Python:

```python
resources=[{"type": "memory_store", "memory_store_id": store_id, "access": "read_only"}]
```

On self-hosted environments the worker must come from the Python, TypeScript or Go SDK, and the feature is unavailable on Claude Platform on AWS and Claude Models on Google Cloud (Anthropic managed).